Four questions show whether an app on Claude Platform has to plan for responses that get stopped midway. Does it follow the events of a Managed Agents session (beta)? Does it carry a conversation forward after a stream ended early? Does it act on unfinished output, a tool call for example, while the response is still arriving? Does it put text in front of users piece by piece? A yes to any of them means that streaming refusals, where a safety classifier stops a streamed response, affect the app.